The same patent-research agent behaves differently in two places. In the staging sandbox at a toy manufacturer it reads only a few approved sites, yet on the company's own servers it looks things up across the whole web.

The environment's setup explains this in Claude Managed Agents (beta). With `limited` networking, the `allowed_hosts` list also applies to the `web_search` and `web_fetch` tools, which is what holds staging to the approved sites. An environment with `unrestricted` networking does not limit those two tools, and neither does a self-hosted environment, where `networking` does not apply at all.

To narrow the tools on the company's servers, the developer uses the agent toolset. In both environment types, each tool can be restricted with `allowed_domains` / `blocked_domains` or turned off with `enabled: false`.